# How the lead-finder skill delivers a prospect list

The lead-finder skill belongs to Anthropic's Small Business plugin, which is published in the anthropics/knowledge-work-plugins repository. Its output template fixes the sequence in which Claude hands over a prospect list, meaning a ranked set of companies that the business owner might approach: "Chat summary first, XLSX second, CRM write only after approval."

**Stage one is the chat summary.** Under the heading "Start with these", Claude lists the top 10 prospects. The template's reasoning is that ten is what an owner will actually read before deciding whether the list is any good. Every entry names the company, its size and location, and the signal (the event that makes the company timely) together with that signal's date and source. A second line gives the contact's name, title and how to reach them.

**Stage two is the spreadsheet.** The full list is attached as an XLSX file with 15 columns. According to the template, the first six (Rank, Company, Why now, Contact, Contact route and Contact confidence) are what gets used, and the remaining columns are evidence.

**Stage three is the CRM write.** Records go into the owner's customer relationship management system, which is HubSpot in the template's example, only after an explicit yes. Before asking for that yes, Claude is told to say exactly what will happen: how many companies and contacts will be added, the name of the tag they will carry, and that nothing existing gets modified. The template explains the caution by noting that a bad bulk import takes hours to unwind, and that the owner has no way to preview it themselves.